Staying in the event loop is the right response to just one of the four idle reasons in Claude Managed Agents. Normal completion (`end_turn`) and terminal failure (`retries_exhausted`) both end it. A pause at the spend cap (`budget_reached`) ends it too, except when the client plans to change the budget or remove it. The remaining case is an agent waiting for a tool confirmation or a custom tool result, which `session.status_idle` reports as `stop_reason.type` `requires_action`. A self-hosted session showing that value with nothing pending has a failed worker instead.